**Vocabulary for platforms that provide Enterprise Frontier Safeguards**

A company that offers Anthropic's Enterprise Frontier Safeguards (EFS) to its own customers works with two sets of terms, one for approval status and one for storage buckets.

*User profile.* The record a platform retrieves for each customer. Its `programs.efs` field (`Programs.Efs` in the C# and Go SDKs) carries the customer's EFS status.

*Status values.* The first of three parts of EFS status information. They are read from `programs.efs.status`. A value of `rejected` tells the platform to move that customer's traffic off EFS.

*Features.* The second part. When a feature the platform relies on is `inactive` and the platform did not remove the customer's eligibility mark, the platform asks its Anthropic account team.

*Change event.* The third part, named `user_profile.program_status_updated` in the API and **Program status updated** in the Claude Console. It arrives through organization webhooks, which are available only on Claude Platform. The event misses some changes, so a platform that subscribes still checks profiles on a schedule.

*Zero data retention (ZDR).* What some customers get instead of EFS. For them, the rules for stopping ZDR replace the responses to `rejected` and `inactive` given above.

*Customer bucket.* Storage held either by the platform or by the customer. The holder matters: a customer with their own bucket reviews their own Safety Cases, and the platform cannot respond to those.

*Bucket lookup.* The means by which a platform finds customer buckets.

*Setup files.* Files belonging to customer bucket setup, which the platform can review.

*Linked workspace.* A workspace that a platform is able to reuse when it handles bucket setup for a customer.